**Trust boundaries of URL mode elicitation**

URL mode elicitation, as defined in Model Context Protocol (MCP) proposal SEP-1036 (created 2025-07-22, Final), directs users to a URL in their browser and sets three trust boundaries. The MCP client never sees sensitive data that the MCP server obtains through URL elicitation. The MCP server must independently verify the user's identity. Third-party services interact directly with users through secure browser contexts. SEP-1036 describes the design as accepted, and the current MCP specification holds authoritative requirements.